# Troubleshooting Admin API access to the Claude Desktop configuration

These entries cover the `desktop_config` endpoint of the Admin API, which reads and replaces the configuration of a Claude Desktop deployment.

## The desktop scopes aren't listed when I create a key

Reading needs `read:desktop_config`, and replacing needs `write:desktop_config`. If the key form doesn't offer them, check which organization you are in. The Primary Owner has to sign in at claude.ai and switch to the Claude Desktop deployment's organization first.

## I didn't copy the key

An Admin API key can't be viewed a second time. The Primary Owner creates keys under **Organization settings > API** with **Create key**, then names the key, selects its scopes, and copies it right away.

## A write that includes headers fails with `400`

The API never returns saved header values. In each `headers` or `customHeaders` map, a stored value appears as `[stored on server - enter a new value to replace]`, and returning that text in a write preserves the stored value. The placeholder is refused in two situations, and the real value is required:

- No value is stored under that header name yet. This happens on a first write, or after renaming a header or a server.
- The write also changes where the headers go, such as by setting a new `baseUrl`.

## The write succeeded, but users' apps can't connect

An API write passes the same server checks as a save in the admin console, yet the console performs additional checks before saving. The API can therefore accept a connection that the apps can't use. Review `config` and confirm that it contains every setting your provider requires, including how users authenticate.